Priya has spent a week writing a Python server that lets an AI agent work with her company's ticketing system over MCP, and she wants a final review before she calls it done. The Python MCP Server Implementation Guide, part of the mcp-builder skill in Anthropic's anthropics/skills GitHub repository, closes with exactly that: a Quality Checklist meant to be run before finalizing a Python MCP server.

The checklist has six groups. Strategic Design comes first, followed by Implementation Quality, Tool Configuration, Advanced Features, Code Quality and Testing. Advanced Features is marked "where applicable", so Priya checks only the items that fit her server. Working down the groups takes her from design questions, through how each tool is declared and coded, to confirming that the server actually starts.